# How to set up and start the clinical-trial-protocol-skill

The clinical-trial-protocol-skill in the anthropics/healthcare repository on GitHub drafts preliminary clinical trial protocols for drugs and medical devices. Getting to its first working step takes three stages.

**1. Install the required server.** The skill depends on the clinical trials MCP server, which supplies the tools Claude uses to look up trials. There are two ways to install it: drag and drop its `.mcpb` file into Claude Desktop, or configure it by hand in the Claude Desktop settings. Step 1 of the skill, the research step, tests MCP connectivity automatically at startup.

**2. Make a request that matches the skill's description.** The description lists the phrases for which the skill should be used:

- "Create a clinical trial protocol"
- "Generate protocol for [device/drug]"
- "Help me design a clinical study"
- "Research similar trials for [intervention]"

The description adds one situation to these phrases: developing FDA submission documentation for investigational products.

**3. Read the welcome message and confirm.** The skill's orchestrator, the part that directs the sequence of steps, follows what it calls a "SIMPLE START" approach. Its instructions tell Claude to show the welcome message before anything else. Claude is then to ask whether you are ready to proceed and to wait for a yes or no. After the confirmation, the instructions send Claude directly into the Full Workflow Logic, in which the subskills, the separate files that carry out each step, run one after another.